Effort keeps mattering even in a Messages API request where Claude does no reasoning first, since it still applies to the text and the tool calls in the reply. In such a request, the response contains no reasoning blocks and leads directly with either the answer or a call to a tool. This is the result of turning off thinking, an option that Claude Sonnet 5.5, Claude Haiku 5.5 and other supported models allow.